Should the paperclip button appear at all? Kenji, who maintains a remote interior design consultation site, faces that question. Designers want to share floor plans during calls, and he also wants to tell them how large an attachment can be.

Two methods on the chat client of the Zoom Video SDK for Web supply the answers. `isFileTransferEnabled()` reports whether chat file transfer is on, and `getFileTransferSetting()` returns its settings, which include `maxFileSize`. The chat guide in the Zoom plugin for Claude reads the settings only once the feature is confirmed as enabled:

```javascript
const isEnabled = chatClient.isFileTransferEnabled();

if (isEnabled) {
  // Get file transfer settings
  const settings = chatClient.getFileTransferSetting();
  console.log('Max file size:', settings.maxFileSize);
}
```

Kenji shows the attachment button when `isEnabled` is true and prints the `maxFileSize` limit beside it.